arfiti-bank-statement-lines is a skill included in the Arfiti plugin for Claude. Its job is to settle the unreconciled statement lines of one bank account, or of one card programme, in the Arfiti finance system, working through Arfiti's MCP tools. The marketplace listing gives examples of how it does so: confirming a payment-batch line, or posting a bank entry or payment through submit.